SEP-2207, the Model Context Protocol (MCP) proposal on refresh tokens created on 2026-02-04, warns of an interoperability gap when implementations lack shared guidance. Inconsistent behavior can hurt in two ways. Users may face a poor experience because they have to re-authenticate frequently, and security can suffer when refresh tokens are issued to clients that cannot store them securely. The proposal has Final status as a historical record, and authoritative requirements live in the current MCP specification.